**The Claude Console said "Workspace settings updated." but Cloud Logging shows no calls to my KMS key. Is something broken?**

Not necessarily. **Workspace settings updated.** is the message the Claude Console shows after you attach a customer-managed encryption key (CMEK) to a Claude Platform workspace. Anthropic's calls to the key show up in your cloud provider's audit log once the key takes effect.

For Google Cloud KMS, also check your logging configuration. Cloud Logging records Anthropic's use of the key through Cloud KMS Data Access audit logs, both Data Read and Data Write, and those are off by default. Turn them on so the calls are recorded.